**Code review: a model allowlist for an Enterprise Frontier Safeguards offering (Python)**

The pull request adds an application-side list of Claude models that the product may show to customers under Enterprise Frontier Safeguards (EFS), the beta feature that keeps eligible customers' safety data in a bucket held by the company or the customer.

```python
# EFS covers only these models; decide per request whether EFS applies
EFS_MODELS = ["claude-fable-5-2", "claude-opus-5-6", "claude-sonnet-5-6"]
```

**Comment 1: the list is too short.** Sixteen models are supported, across four families:

```python
EFS_MODELS = {
    "fable": ["claude-fable-5-2", "claude-fable-5-1", "claude-fable-5"],
    "opus": ["claude-opus-5-6", "claude-opus-5-5", "claude-opus-5",
             "claude-opus-4-8", "claude-opus-4-7", "claude-opus-4-6",
             "claude-opus-4-5-20251101"],
    "sonnet": ["claude-sonnet-5-6", "claude-sonnet-5-5",
               "claude-sonnet-5", "claude-sonnet-4-6"],
    "haiku": ["claude-haiku-5-5", "claude-haiku-4-5-20251001"],
}
```

**Comment 2: the code comment has the scope wrong.** EFS isn't a per-request decision. It is turned on for a workspace and then applies to every request there. What each request does carry is a user profile ID, the identifier of an API record that marks which customer or application sent it. The ID is needed because many customers' requests can share one workspace.

**Comment 3: name the deployment platform in the description.** Offering EFS is in beta on five platforms: the Claude API, Claude Platform on AWS, Claude Models on Google Cloud (Anthropic managed), Amazon Bedrock (bedrock-runtime) and Claude Models on Google Cloud (Google managed). The last two have setup paths of their own. Amazon Bedrock has a dedicated guide for applying and setting up, and the Google managed platform uses the Google Cloud setup steps for platforms in place of the standard steps.